Breaking on every idle event makes a Claude Managed Agents client stop reading too early. One kind of idle event has to be read past, while all the other idle events, along with `session.status_terminated`, are valid exits from the stream loop. The TypeScript condition for the idle case has two parts for that reason:

```ts
if (event.type === 'session.status_idle' && event.stop_reason.type !== 'requires_action') break
```

The exception is the `session.status_idle` event whose stop reason type is `requires_action`.